**Q: How does the Rust MCP client shut down the server process it launched?**

A small `cleanup` method does it. The Rust client in the Model Context Protocol (MCP) "Build an MCP client" tutorial runs the MCP server as a child process and holds the connection in `self.session`. Its `cleanup` method stops both the session and that child process:

```rust
async fn cleanup(&mut self) -> Result<()> {
    if let Some(session) = self.session.take() {
        let _ = session.cancel().await;
    }
    Ok(())
}
```

Calling `take()` moves the session out of the client. If one was present, `session.cancel().await` ends it, and `let _ =` discards the outcome of that call. When no session exists, the method skips the cancel step. It returns `Ok(())` in both cases.